`aud` in a v2.0 Microsoft Entra token holds the client ID of the app registration that represents the Claude API audience, written as the `<APP_ID>` GUID. An Anthropic federation rule always matches this claim: its `audience` field must equal the token's `aud` value exactly. The claim holds the GUID alone, while `api://<APP_ID>` is the registration's identifier URI. Tokens whose `ver` is `1.0` differ in claim names and values.